The Create Agent endpoint (`POST /v1/agents`, Managed Agents beta of the Claude API) is called on `api.anthropic.com` with four headers in Anthropic's curl example. They are `Content-Type`, `anthropic-version`, `anthropic-beta` and `Authorization`. The API key travels as a bearer token in `Authorization`, read from the `ANTHROPIC_API_KEY` environment variable.

```bash
-H 'Content-Type: application/json' \
-H 'anthropic-version: 2026-10-21' \
-H 'anthropic-beta: managed-agents-2026-04-01' \
-H "Authorization: Bearer $ANTHROPIC_API_KEY" \
```